**`web_fetch` config in `anthropic_beta_agents`**

`items.tools.agent_toolset_20260401.configs.web_fetch` is the config entry for the `web_fetch` tool in the `anthropic_beta_agents` data source of the Anthropic Terraform provider. It has six attributes, every one of them read-only. Two are lists of strings, one is a Boolean, one is a Number, and two are nested Attributes blocks, as listed here with their types.

```text
items.tools.agent_toolset_20260401.configs.web_fetch
  allowed_domains     (List of String)
  blocked_domains     (List of String)
  enabled             (Boolean)
  max_content_tokens  (Number)
  permission_policy   (Attributes)
  url_sources         (Attributes)
```